**We went with the UI Toolkit for our Zoom Video SDK app. Now we've been asked to add a snapshot feature and to detect screen sharing. How much should we handle ourselves?**

For the ordinary work, very little. The Video SDK session lifecycle reference in the partner-built Zoom plugin, found in Anthropic's knowledge-work-plugins repository, advises that apps using the UI Toolkit let the Toolkit manage most of the session lifecycle and rendering.

Custom features need a check first. Snapshots and screen-share detection are the two examples that the reference gives of "custom" needs. For each one, confirm whether the Toolkit exposes it or whether you must use the underlying SDK APIs. The reference doesn't say which route applies to either feature, so verify both.